Custom tools and web actions share one request in a museum-membership concierge, and its routing code has to tell which calls go to the browser and which go to the ticket database.

The browser use tool on Claude Platform (`browser_toolset_20260801`) labels its calls. When Claude uses it, the response ends with `stop_reason: "tool_use"` and carries one or more `tool_use` blocks. Each block gives the member tool (the specific browser action) in `name` and includes `"toolset_name": "browser"`. A block from `claude-opus-5-6` looks like this:

```json
{
  "type": "tool_use",
  "id": "toolu_01NRLabsLyVHZPKxbKvkfSMn",
  "name": "navigate",
  "toolset_name": "browser",
  "input": { "url": "https://example.com/docs" }
}
```

The concierge can send every block marked `"browser"` to its browser automation and choose the action from `name`. It should loop over the whole `content` array, since one response can hold several calls, such as `navigate` followed by `read_page`.